# Briefing: sessions and data beyond the reach of Claude Code's HIPAA example files

**Subject.** The anthropics/claude-code repository offers two sample files, `settings-hipaa.json` (deployed as `managed-settings.json`) and `managed-mcp-hipaa.json` (deployed as `managed-mcp.json`), for organizations that have the HIPAA configuration applied. Their README lists what they don't cover. Four of those items concern identity, delivery, and stored data.

**Some sessions never read the computer's settings.** These are the Claude Code GitHub Action, personal accounts on unmanaged computers, and browsers or other apps. The README assigns them to the organization's identity provider and network controls.

**The organization check skips Claude Console.** `forceLoginOrgUUID` is the key that holds the organization ID, and Claude Code exits at startup for a claude.ai sign-in that doesn't match it. The key checks claude.ai sign-ins only. Claude Console sign-ins fall outside it, and the README's advice is not to give developers Claude Console access.

**Server-managed settings need the same keys.** Where an organization uses server-managed settings alongside these files, an Owner should add the same keys there. The file should still stay on every computer: Cowork (local mode) reads only the managed settings present on the computer.

**Data can outlive the retention period.** The sample sets a 30-day retention period for local session data, adjustable through `cleanupPeriodDays`. Cleanup happens only when Claude Code runs, and it never deletes auto memory. The README points to the documentation pages "Check the retention sweep" for confirming that each computer runs cleanup and "Manage local session data" for what to delete when a developer leaves.